**Q: I assume Chronograph just switched on Claude Enterprise for everyone and let people figure it out themselves. Is that how it went?**

No. Anthropic's case study says Chronograph, a private equity portfolio monitoring company, used a structured two-month rollout. During the first month, it established knowledge-sharing systems with searchable databases of successful prompts, Projects and Artifacts. At Chronograph, Projects serve collaboration and Artifacts serve rapid prototyping. In the second month, the company launched "AI Salons," sessions where colleagues demonstrate real-world applications, which accelerated adoption across teams. Productivity gains came immediately, according to the case study, as teams began using Claude for email drafting, data analysis and document review.